Instructions stored in an extra directory reach Claude Code or not depending on the file that holds them. Suppose you add two directories with `--add-dir`, one with a `CLAUDE.md` and one with only an `AGENTS.md`. The first directory's file loads, while the second one's stays out, even though the **Project instructions** setting lets Claude read `AGENTS.md` elsewhere. This comparison holds while `CLAUDE_CODE_ADDITIONAL_DIRECTORIES_CLAUDE_MD` is set.